The `name` and `description` fields in an Agent Skill's metadata are particularly critical. Claude uses them when determining whether to trigger the Skill in response to the current task. At startup only this metadata is pre-loaded, and the main `SKILL.md` file is read once the Skill becomes relevant. Authors should therefore make sure that the two fields clearly describe both what the Skill does and when it should be used.